Only what a user types or approves gets added to configuration during this setup. Personal Claude history, other conversations and the home-directory CLAUDE.md are left unread, and even a firm or team mentioned earlier in the current conversation requires Claude to ask first. The resulting practice profile rests solely on the interview answers. These data-source rules come from the cold-start-interview skill of the `legal-builder-hub` plugin in the anthropics/claude-for-legal repository.